Swapping one model string for a newer one was the whole upgrade plan for a sports-recap generator that turns match statistics into articles. Before merging, the maintainer hesitates: she has no list of what might break, or of how the newer model's behavior differs.

The `claude-api` skill has a subcommand for this. The skill is an open-source Agent Skill, bundled with Claude Code, that gives Claude up-to-date reference material on the Messages API. Its `migrate` subcommand provides step-by-step guidance for migrating to a newer Claude model. The guidance includes breaking changes as well as behavior shifts, the two things her one-line edit leaves unchecked.

In Claude Code, or any other environment where the skill is installed, she types:

```text
/claude-api migrate
```

The skill also carries current model IDs, context window sizes and pricing, so she can confirm the identifier for the target model.